Can an App Service app get around Anthropic's 1-hour issuer default by refreshing its Microsoft Entra token sooner? It cannot. Managed identity tokens span as much as 24 hours between `iat` and `exp`, Azure caches them per resource for that window, and no forced early refresh exists. Until the federation issuer accepts that span, the Claude API exchange fails with `401` `authentication_error` and the opaque text `Authentication failed`. The change belongs on Anthropic's side: set the issuer's `max_jwt_lifetime_seconds` to `86400`, accepting that a leaked token stays usable for exchange longer.